`session.budget.max_list_cost.amount` reads back the spending cap, in cents, on a Claude Managed Agents (beta) session made with the Python SDK. The value comes from the `budget` argument given at creation. Here `agent` and `environment` already exist, and the cap is $1.25 USD:

```python
session = client.beta.sessions.create(
    agent=agent.id,
    environment_id=environment.id,
    budget={
        "type": "limit",
        "max_list_cost": {"amount": "125", "currency": "USD"},
    },
)
print(session.budget.max_list_cost.amount)  # 125
```

The printed `125` means 125 cents. On Amazon Bedrock, most Managed Agents session samples need changes.